The lookback window of risk detection in self-hosted Claude Managed Agents sets how far into past sessions the first check reaches, and it measures 28 days. Sessions from that period are reviewed with Claude Haiku 5.5. Later daily checks use a different boundary, since they review new and changed sessions counted from the last check.